The `instructions` string in the Python call below becomes the entire summarization prompt for threshold compaction, the beta Claude Messages API feature that summarizes older context at a token threshold. It is not appended to the default prompt; the default is dropped completely. C# and Go spell the field `Instructions`.

```python
client = anthropic.Anthropic()
messages = [{"role": "user", "content": "Help me build a website"}]
response = client.beta.messages.create(
    betas=["compact-2026-01-12"],
    model="claude-opus-5-6",
    max_tokens=16000,
    messages=messages,
    context_management={
        "edits": [
            {
                "type": "compact_20260112",
                "instructions": "Focus on preserving code snippets, variable names, and technical decisions.",
            }
        ]
    },
)
```